The deployment script for a warehouse inventory assistant stops with a blank variable called `WORKSPACE_ID`. The engineer has finished Anthropic organization setup for Claude Platform on AWS but has no idea what value belongs there or what it looks like.

After organization setup, the **Claude Platform on AWS** service page in the AWS Console gains a sidebar with **Home**, **API keys**, **Quickstart**, and **Workspaces**, and the AWS Console prompts for a workspace to be created. The engineer creates one, then reads its ID under **Workspaces** on that service page. The Claude Console shows the ID too.

A valid value is easy to recognize: it is `wrkspc_` followed by an alphanumeric identifier. The inventory assistant needs it because inference and resource requests to Claude Platform on AWS carry the `anthropic-workspace-id` header.